When the changes to review sit on a particular branch, the session has to mount that branch. Claude Managed Agents, in the `managed-agents-2026-04-01` beta, takes the branch as a small object with a `type` of `"branch"` and a `name`. It goes inside the `github_repository` entry of `resources` on `POST /v1/sessions`, alongside `url`, `mount_path` and `authorization_token`. The key for that object is `checkout`:

```json
"checkout": { "type": "branch", "name": "feature-branch" }
```